No inbound ports need to be opened for Claude to reach MCP servers on a private network. Suppose an engineering team runs an internal MCP server that fronts its build system and wants Claude connected to it. An outbound-only connection from that network is enough, and the Claude Platform feature that provides it is MCP tunnels.